The configuration of the law-student plugin in Anthropic's claude-for-legal repository can be changed in three ways. A student can edit the config file directly for a quick change, or run one of two commands, the first for a full re-interview and the second to re-check what is connected:

```
/law-student:cold-start-interview --redo
/law-student:cold-start-interview --check-integrations
```

According to the skill, students most commonly tweak their class list, their bar jurisdiction or exam date, and their learning-style default (drill-me vs explain-to-me).